**Who decides: model, application or user**

One way to tell the building blocks of a Model Context Protocol (MCP) server apart is to ask who makes the decision to use them. If Claude chooses the moment to make a call, the primitive is model-controlled and is called a tool. If the host application chooses what gets loaded into context, it is application-controlled and is called a resource. If a person picks it from a slash command or a menu item, it is user-controlled and is called a prompt. Those three are the server-side primitives that MCP defines, as the `build-mcp-server` skill in Anthropic's `mcp-server-dev` plugin describes them.